**Could someone give me a copy-paste terminal command for listing a skill's versions directly against Anthropic's API? I just want to test quickly before writing any code.**

This curl command calls List Skill Versions, a beta endpoint of the Claude API:

```bash
curl https://api.anthropic.com/v1/skills/$SKILL_ID/versions \
    -H 'anthropic-version: 2026-10-21' \
    -H "Authorization: Bearer $ANTHROPIC_API_KEY"
```

Two shell variables need values first: `SKILL_ID` is the skill's unique identifier, and `ANTHROPIC_API_KEY` is your key, sent as a bearer token in the `Authorization` header. The host is `api.anthropic.com`, and the `anthropic-version` header is set to `2026-10-21`. A successful call returns JSON with a `data` array of versions and a `next_page` token, with 20 results per page by default.